**Q: How does the dpa-review skill know whether to stop me before I sign, and what does it need from me to continue?**

It checks your configured role. Before a Data Processing Agreement (DPA) is signed or countersigned, the `dpa-review` skill in the privacy-legal plugin of Anthropic's claude-for-legal repository tells Claude to read the `## Who's using this` section of the plugin's config file:

```
~/.claude/plugins/config/claude-for-legal/privacy-legal/CLAUDE.md
```

If the Role there is Non-lawyer, Claude is to ask, "Have you reviewed this with an attorney?" A yes lets the work proceed, while a no leads to a brief for you to bring to an attorney. The skill's wording on the gate is firm: "Do not proceed past this gate without an explicit yes."